**Get Bundle Repositories: what the response holds**

A Get Bundle Repositories call returns two lists for one Claude Tag Bundle: `repositories`, the GitHub repositories with write access, and `read_only_repositories`, the ones with read-only access. Both lists arrive whole, because the call isn't paginated. Each is ordered by Unicode code point, with letter case ignored. When a repository has write access, the response puts it in `repositories` only. The call belongs to the Claude Tag API, a beta (header `experimental-claude-tag-2026-10-21`) that only Claude Enterprise organizations can use.